**Finding the resolved settings of a single MCP tool**

The resolved settings for an individual MCP tool in the beta Claude Managed Agents API come down to three values: the tool's `name` (a string), an `enabled` boolean, and the `permission_policy` that applies to tool execution. The object holding these fields is `BetaManagedAgentsMCPToolConfig`. Its counterpart for overriding a tool's configuration is a separate object, `BetaManagedAgentsMCPToolConfigParams`.